Paying or sending a message counts as a sensitive operation for Anthropic's proactive agent, which checks with the user before either one. Past and ongoing activity is visible to the user, who is able to steer the agent's work. Anthropic lists these controls under the heading "Safe, secure, private" for Claude Duet, its research preview that runs on Opus 5.5.